**Can one Zoom Rivet process cover several Zoom products, or is it mostly for chat bots?**

Both uses appear among the scenarios listed by the `rivet-sdk` skill in the partner-built Zoom plugin for Claude. One scenario for Zoom Rivet, the Node.js server framework for Zoom integrations, is a Team Chat slash-command bot combined with enrichment from the Team Chat data API. Another is a multi-module backend in which Users, Meetings, Team Chat and Phone share one process. The skill points to `scenarios/high-level-scenarios.md` for details on these and its other scenarios.